**Getting a refresh token in Linked billing**

The way your back end bills customers decides if a refresh token is necessary in Claude Platform's Linked billing beta. When it is, turn on the **Offline access** setting for your app and request `billing:attribution offline_access` as the scope. An app that can do without a refresh token asks `auth.claude.com` for only the base Linked billing scope, `billing:attribution`:

```json
"scope": "billing:attribution"
```